A veterinary-records startup protects its alert receiver with a long random path in the URL and believes any request that lands there. That path proves nothing about who sent the request.

Organization webhooks, in beta on the Claude API, give the receiver a real check. An organization webhook endpoint is a URL where Anthropic sends events about your organization, such as an encryption key that stops working. Deliveries follow the Standard Webhooks specification, and each one arrives with three headers:

```text
webhook-id
webhook-timestamp
webhook-signature
```

Verify the signature before trusting the event. Any Standard Webhooks library can do it, using the endpoint's signing secret. That secret starts with `whsec_`, and only the responses that create the endpoint or replace the secret include it, so the startup must store it securely.